The launch-watcher agent, from the Product Counsel Plugin in Anthropic's claude-for-legal repository, is instructed to begin by reading the plugin's configuration file:

```
~/.claude/plugins/config/claude-for-legal/product-legal/CLAUDE.md
```

From it the agent takes three things: the location of the launch tracker, the risk calibration table (the plugin's record of what the company blocks and what it waves through) and the escalation channel. Its second step is to query the tracker for tickets whose target date is 30 days out or less.